`default_inference_geo` and `allowed_inference_geos` are workspace settings in the Claude Console that enforce a geo policy across all API keys in a Claude Platform workspace. The allowed list restricts where inference may run, and a request that names a geo outside it gets a 400 error. The default fills in when a request leaves out `inference_geo`. Together with that per-request parameter, they replace the legacy organization-level US-only opt-out. On Claude Models on Google Cloud (Anthropic managed), the Console shows both settings as read-only.